A webinar platform developer notices that her bot's participant list goes stale when someone takes over as host or renames themselves mid-session. Three callbacks in the Zoom plugin's Linux Video SDK session-join example (anthropics/knowledge-work-plugins on GitHub) track these changes. `onUserHostChanged(IZoomVideoSDKUserHelper*, IZoomVideoSDKUser*)` prints the new host's name. `onUserManagerChanged(IZoomVideoSDKUser*)` prints the user's name along with `isManager()`. `onUserNameChanged(IZoomVideoSDKUser*)` prints the new name. Every one of them checks the user pointer for null before reading it.

```cpp
void BotDelegate::onUserManagerChanged(IZoomVideoSDKUser* pUser) {
    if (pUser) {
        printf("[EVENT] Manager changed: %s (Is Manager: %s)\n", 
              pUser->getUserName(), 
              pUser->isManager() ? "Yes" : "No");
    }
}

void BotDelegate::onUserNameChanged(IZoomVideoSDKUser* pUser) {
    if (pUser) {
        printf("[EVENT] User name changed to: %s\n", pUser->getUserName());
    }
}
```

Only the host callback takes the extra user helper argument. She can update her own list inside each null check.